**MCP elicitation in Claude Code**

Elicitation is the Model Context Protocol (MCP) feature that lets a server request structured input from the user in the middle of a task. A server uses it when it needs information it can't get on its own. Claude Code displays an interactive dialog in the terminal, then passes the user's response back to the server. The user configures nothing, because the dialogs appear automatically whenever a server requests them.